The platform team at Noor's publishing company sent her a short note: their proxy for model traffic expects its key in the `x-api-key` header, and the key is stored as a repository secret called `GATEWAY_API_KEY`. She has to wire the repository's automation to it.

That proxy is an LLM gateway, and Claude Code GitHub Actions reaches it through two environment variables on the step. `ANTHROPIC_BASE_URL` holds the gateway address. `ANTHROPIC_API_KEY` holds the gateway key, and Claude Code sends a credential from that variable in the `x-api-key` header:

```yaml
steps:
  - uses: anthropics/claude-code-action@v1
    env:
      ANTHROPIC_BASE_URL: https://llm-gateway.example.com
      ANTHROPIC_API_KEY: ${{ secrets.GATEWAY_API_KEY }}
```

Noor swaps in her real gateway URL. She leaves out the `anthropic_api_key` input, because it would override the `ANTHROPIC_API_KEY` variable.